At an architecture practice, a designer built her own plugin and passed it along to colleagues. The developer of the firm's tools portal wants a button that adds or removes recipients, and also has a report that one listed colleague cannot use the plugin.

What the designer handed out are shares. In the Claude Enterprise Plugins API, shares exist only on member-owned plugins, and they are read-only. The portal can display them through `GET /v1/organizations/plugins/{plugin_id}/shares`, but this API offers no write behind an add or remove button.

As for the colleague's report, being listed does not guarantee access. A listed share gives access only while that kind of sharing is turned on for the organization in claude.ai, so that setting is worth checking first.